# Command reference card for the Anthropic Terraform provider

These commands come up after the first apply of a configuration that uses `anthropics/anthropic` to manage Claude Platform. Each entry gives the purpose and the catch.

**`terraform plan`**
Run it on a schedule to catch drift, which means changes made outside Terraform. It is one half of a pair.

**`terraform plan -refresh-only`**
Give it the same schedule as the ordinary plan. It reveals a federation rule that someone enabled in another workspace. The catch is timing: once a `terraform apply` has run after that change, this command no longer shows it.

**`terraform plan -generate-config-out=generated.tf`**
After you add an `import` block, this writes the resource block for an existing object. It helps when a server error, a dropped connection or an interrupted apply has left an object on the platform with no entry in Terraform state. Confirm that the object exists first. Skipping the import means that the following apply can duplicate the object or fail.

**`terraform output -raw session_request`**
This prints a complete Managed Agents session request body for the SDK's method that creates a session. It depends on the configuration rendering such an output, as the `managed-agents/coding-agent` example in `anthropics/terraform-provider-anthropic` does.

**`TF_LOG_PROVIDER=DEBUG terraform apply 2> provider.log`**
This captures all requests and responses in `provider.log`. The provider masks two categories in logged API traffic: its own credentials, and fields flagged as sensitive in the schema. Error messages and other fields can still carry a secret, so inspect the file before it goes to anyone else.